**If I'm going to project a photo or play a video, I figure that belongs in my plan and not on the kids' handout. Is that what the skill does?**

That matches the rule. In the `k12-lesson-plan-creation` skill, included with Claude for Teachers, anything the teacher displays, such as a video, a photo or a projected image, lives in the lesson plan. Claude names it in two places there: in the Materials list and in the script for the phase that uses it. A student page carries only what is printed on it. Offers and pointers to the chat conversation also stay out of the documents entirely, so neither the plan nor a handout should refer back to the chat.